Section 7 (Third-Party Work) of the Claude for Legal Individual Contributor License Agreement v2.2 covers work that is not the contributor's original creation. A contributor may submit such work to Anthropic, PBC, separately from any Contribution, the agreement's term for an original work of authorship the contributor intentionally submits. In doing so, the contributor identifies the complete details of where the work came from and of any license or other restriction they are personally aware of, including, but not limited to, related patents, trademarks, and license agreements. The work is also conspicuously marked.